Users of Aisha's contract-drafting app stare at a blank panel while the model reasons, since she hides the reasoning text. Her workaround is a spinner with a timer, which says nothing about actual progress.

The Claude Messages API offers a better signal in beta. With `thinking-token-count-2026-05-13` set in the `anthropic-beta` header, `thinking_delta` stream events include `estimated_tokens`, an estimate of the thinking tokens generated since the previous count. Adding up the values across the response gives a progress indicator.

The field is present whenever that beta is set, but it is `null` unless two things hold: thinking text is being withheld, for example when `thinking.display` is `"omitted"`, and a count is due. Her Python code must skip nulls, and the total is a lossy display hint, not a billable count.

```python
if delta["type"] == "thinking_delta" and delta["estimated_tokens"] is not None:
    progress += delta["estimated_tokens"]
```